**`PostgresSessionStore`: changing the `entry` column type**

`PostgresSessionStore`, the Postgres reference session store adapter for the Claude Agent SDK for Python, declares its `entry` column as `jsonb` in the `claude_session_store` table. Since `jsonb` reorders object keys when data is read back, the storage is not byte-stable. To get byte-stable storage, switch the column to `json`, which preserves the text as-is, or to `text`. The SDK itself does not need this change, because its `SessionStore` contract asks only for deep-equal results. The adapter is reference code, not maintained for production.